**Q: Who does the failure triage when a Claude API hill-climb stops improving, and can it be done from the summary scores alone?**

A: Scores aren't enough. In the categorization round of the eval hill-climbing workflow (`/claude-api hillclimb`), a fresh analyzer subagent is spawned, isolated in the same way as the analyzer of a normal round. It takes every failure remaining in the train split (the cases that are read while iterating) and reads each transcript far enough to tell the root cause. There are five buckets:

- **Artifact gap:** the model never had the fact it needed.
- **Grader disagreement:** correct-looking output is marked wrong.
- **Harness / infra:** the case broke before producing scorable output.
- **Structural:** the content exists but wasn't reached.
- **Variance:** identical-code runs flip results as much as a round's change does.